**A structured record for each demand letter**

Two materiality judgments close the record kept for a demand letter: what the auto-heuristic says, and the user's call of material, immaterial or TBD at post-send. Just before them sit a Seed documents table and, if applicable, a Strategic section. Earlier sections cover Posture, which the draft skill reads, plus Parties, Triggering event, Legal / contractual basis, Desired outcome, Deadlines, Prior outreach and Distribution. At the top are a work-product header and a status (`intake`, `ready-to-draft`, `drafted`, `sent` or `closed`). This layout is the `intake.md` template of `/demand-intake` in Anthropic's claude-for-legal repository.